# Decision guide: which credential does an Anthropic Admin API call need?

The Admin API (`/v1/organizations/*`) manages an Anthropic organization, and the right credential depends on the endpoint. Answer these questions in order.

**Is a Claude Enterprise organization calling the Claude Enterprise Analytics API, RBAC groups or roles, or spend limits?** Use a scoped key. The organization's primary owner creates it in claude.ai and gives it the scopes that match the calls; reading custom roles takes `read:members`. An `sk-ant-admin` key is the wrong credential here.

**Does the call touch service accounts, federation issuers or federation rules, or does it create, change or delete a telemetry destination?** These requests refuse API keys. They need an OAuth token with the `org:admin` scope, placed in `ANTHROPIC_AUTH_TOKEN` and sent as `authorization: Bearer`. Such a token reaches nearly every Admin API endpoint of a Console organization.

**Is the target the Compliance API's Activity Feed?** The `org:admin` token does not cover it. Use an Admin API key.

**Is it one of the many remaining endpoints?** Most of them accept an API key from `ANTHROPIC_API_KEY`. It can be an Admin API key, which starts with `sk-ant-admin` and which organization admins create in the Claude Console, or an organization-scoped key linked to a user or service account.

**Is the only key at hand scoped to a workspace?** It works for `GET /v1/organizations/me` and for no other Admin API endpoint.

**Does the same program also call the Messages API?** It needs another credential for that. Neither an Admin API key nor a token whose only scope is `org:admin` works on the Messages API.

The default SDK client and the `ant` CLI pick up both environment variables without configuration.